`sessionName` and `userName` are the two required inputs to the backend token contract in the Video SDK Token Contract Test Spec, a reference file in the partner-built Zoom plugin for Claude. The first, `sessionName`, is the session or topic identifier used for the join. The second, `userName`, is the display name that appears in the session. A Zoom Video SDK client on Android, iOS, macOS or Unity supplies both when it asks the backend for a token.